# Worked Example: Redesigning a Practice Exam with Claude at Syracuse University

**The setting.** Jeff Rubin, Syracuse University's Senior Vice President and Chief Digital Officer, had 30 years of teaching there behind him when Anthropic's case study on the university's Claude deployment was written. He described the weakness of the century-old lecture model as the difficulty of reaching each student where they are, adding, "You can't individualize it." Persuading faculty that AI belonged in the classroom was one of the rollout's two challenges; the other was preparing decades of institutional data for Claude. Rubin began with his own class.

**First attempt.** He built a practice exam made of multiple-choice questions. Students who used it scored only marginally above average.

**Diagnosis.** Rubin consulted experts at Syracuse's School of Education. They told him that multiple choice was not testing recall: students were clicking through the answers without engaging with the material.

**Second attempt.** He rebuilt the assessment to work like a flash card, in three steps:

1. The student receives a term.
2. The student types in an answer.
3. Claude grades the response and identifies where it could be stronger, drawing on actual words Rubin has used in class.

**Result.** The case study reports that exam scores jumped 12 points, the highest first-exam results in Rubin's 15+ years of teaching the course. Rubin attributed the difference between the two attempts to his own design choices: "It wasn't the tool. It was how I was using it."